**Reviewing a guide before handing over exchange credentials**

A user who connects an exchange account through the TRES Finance plugin for Claude Code is pointed to the same help article twice: once at the start of the exchange flow (step EX-1) and once more just before credentials are requested (step EX-3). The tres-wallets-upload skill tells Claude to present the link both times. That article is the Tres Finance Exchange Integration Guide, found at https://help.tres.finance/article/integrating-your-exchange-accounts-with-tres-finance.